A `brand-guidelines` skill may depend on the user handing over brand assets or templates, which shows why building a skill's reusable resources can require user input. Those resources, the files in `scripts/`, `references/` and `assets/`, are where implementation starts. The author also removes unneeded example files and directories and creates only those among references/, examples/ and scripts/ that are really needed. These instructions for Claude Code plugin skills come from the plugin-dev plugin's skill-development skill.